Marta, an operations lead at a logistics firm, has to tell her leadership how active the whole company was in Claude over the past month. She does not need a row for every employee, only totals for the organization across a span of days.

The Claude platform's beta organization Analytics API has an endpoint for this, named Get Activity Summaries:

```
GET /v1/organizations/analytics/summaries
```

It returns organization-wide activity summaries for a date range. Both properties match what Marta needs. The scope is the whole organization, and the period is a range of dates, whereas endpoints such as `/v1/organizations/analytics/users` cover a single given day. The response is made of per-day entries, each described by the `BetaAnalyticsSingleDayActivitySummary` object, so Marta can follow the organization's activity day by day through the month she requested.